**Q: There's a built-in agent in Claude Code literally named `claude`. What is it for, and what model does it use?**

The `claude` agent is the catch-all among Claude Code's built-in helper agents. Claude uses it when a task doesn't fit a more specialized agent, and it has every tool available to subagents.

It has no model of its own. When Claude spawns it as a subagent, it follows the subagent model order, the sequence that Claude Code uses to pick a subagent's model.

The agent has a second role as well: it's the default agent for a dispatched background session. In that role, the permission mode it starts in depends on how the session was started.